**Python to TypeScript: interfaces and contracts**

Interfaces and contracts were the language gap in Mike Krieger's Python-to-TypeScript migration with Claude Code, as Anthropic's July 16, 2026 article describes it. Python doesn't require a contract declaring what shape of object a function accepts or what it returns:

```python
def register(handler):
    handler.setup()
    return handler.run({"retries": 3})
```

Any object with `.setup()` and `.run()` works in this function, and learning which objects actually get passed in means reading the whole codebase. TypeScript does require the contract, and it must be written down before the equivalent code compiles.